A junior programmer has to explain in a code review how the team's keyword search ranks text chunks. So far he can only say that it "looks for matching words."

The team uses BM25 (Best Match 25), a lexical search algorithm for RAG (retrieval-augmented generation) pipelines. The Claude Academy course "Claude with Amazon Bedrock" breaks its handling of a query into four steps:

1. Tokenize the query, breaking the user's question into individual terms.
2. Count term frequency, seeing how often each term appears across all documents.
3. Weight terms by rarity, so that less frequently used terms get higher importance scores.
4. Score documents, finding the text chunks that contain more instances of the higher-weighted terms.

Applied to a query containing "INC-2023-Q4-011", these steps give that rare ID a high weight, and chunks containing it rank higher.